To check who belongs to a Claude Enterprise (claude.ai) group and drop one name from it, you need the group's ID and that person's user ID. Read the list with `GET`, then send `DELETE` with the user ID added to the end of the URL. Adding someone is a `POST` to the same URL used for reading. In the Admin API that URL is `/v1/organizations/rbac_groups/{rbac_group_id}/members`, so a removal goes to `/v1/organizations/rbac_groups/{rbac_group_id}/members/{user_id}`.